**Worked example: moving hosted-service workers to a self-hosted Claude Managed Agents server**

A team already operates workers for Anthropic's hosted Managed Agents service. One process polls for work, and each session's tools run in a container. The team now has its own server, and the existing workers can serve it.

**Step 1: repoint the polling process.** Running `cma-server-admin bootstrap`, from the server's admin CLI, creates an environment and prints three `export` lines. The team gives their values, `ANTHROPIC_BASE_URL`, `ANTHROPIC_ENVIRONMENT_ID`, and `ANTHROPIC_ENVIRONMENT_KEY`, to the process that polls.

**Step 2: set the shell variables.** That process starts with an empty `histchars`, with `HISTFILE=/dev/null`, and with `INPUTRC` naming a file that turns off completion. Together they make the shell behind the `bash` tool run commands as the agent wrote them.

**Step 3: narrow the containers' credentials.** The team's spawn script used to forward the environment key. That line is removed, since the server would accept the key for any session in the environment. Each container gets its work item's secret, valid for that session alone. The script pipes the secret to the container's standard input rather than setting `ANTHROPIC_WORK_SECRET`. The container writes it to a file readable only by its own user, and `ANTHROPIC_WORK_SECRET_FILE` gives the path. Each container's base URL must also be reachable from inside it.

**Step 4: audit the session images.** The team compares each image with the requirements for a custom sandbox image: packages, shell settings, and helper scripts. One image lacks `cma-with-repositories`, the script that clones a session's repositories. Left unfixed, its sessions would run without a repository and the client would receive no error, so the team adds the script and places it in front of the worker's command.